A retail chain's infrastructure developer is replacing a spreadsheet that tracks how each Claude Enterprise organization is configured. He wants a generated inventory of organizations, roles, groups and active settings.

A Compliance Access Key with `read:compliance_org_data` gives the Compliance API access he needs. The scope reads organization metadata, meaning names, types, roles and groups. It also reads the effective settings in force for organizations under the parent organization, the top level of a Claude Enterprise tenant. Security posture is covered too: the current results of most of an organization's security controls, along with the attestations shown in the response.

The scope stops short of user listings and group membership, which require `read:compliance_user_data`. If the inventory needs a "who is in this group" column, the key must be created with both scopes.